Seven fields are pulled from each sales call transcript for the CRM. Two concern the next step: what was agreed and by when, which is usually said in the last two minutes, and whether it falls to the business owner or the customer. The other five are budget signal, meaning any number mentioned even in passing, timeline, objection, other people named and competitor mentioned. Claude is given this list by crm-autopilot, a skill in Anthropic's small-business plugin that ranks the recorded call's transcript as its highest-value input.